An office manager, Grace, is approving an AI agent's access to her law firm's registrar account. Her question is simple: which actions can actually change something, as opposed to just looking?

For the Porkbun MCP server, Porkbun's official plugin in the Claude marketplace, the tools that make changes include these six:

- `register_domain`
- `renew_domain`
- `transfer_domain`
- `update_auto_renew`
- `update_nameservers`
- `update_contacts`

The first three register, renew and transfer a domain. The three `update_` tools alter the auto-renew setting, the nameservers and the domain contacts.

Two safeguards in the listing bear on Grace's review. It says write tools attach an Idempotency-Key so retries never double-charge, and that per-key domain/IP allowlists let a user scope a key to exactly what an agent should touch.